A Claude Platform on AWS API key is the credential for integrations that authenticate to Claude Platform on AWS with a key instead of SigV4 signing. An integration migrating from Amazon Bedrock needs a new key of this kind in place of its Amazon Bedrock API key, whether it ran on `bedrock-mantle` or `bedrock-runtime`. The key is only part of the requirement: the IAM permissions to use it must be in place too.